Each diagnosis graded ❌ Wrong or 🚫 Harmful during a replay in Anthropic's On-Call Kit has to come with a concrete proposed diff: the change to the playbook that would have prevented the failure. Those diffs sit alongside a table recording incident, grade, a one-line reason and a link. Writing all of this down is the fifth step of the kit's replay protocol, and the destination is `eval/replay-results.md`.